"What access do you need, exactly?" the IT manager at a cinema chain asks a developer who wants claude.ai project IDs in order to label projects by venue. The answer depends on which of three sources she picks.

* **Export CSV** on claude.ai's spend by project or tag page needs a role that can view spend by project.
* The Claude Enterprise Analytics API has to be turned on, and it needs the `read:analytics` scope.
* List projects in the Compliance API needs the Compliance API turned on and the `read:compliance_user_data` scope.

The third option carries the widest reach, since a key with that scope can read every chat, file, and project in the organization. If she chooses it, the scope goes on its own key, apart from the key that sets project tags (beta, header `ce-project-tags-2026-10-09`).